**Could my manifest be what's blocking the plugin?**

*I hand-edited `.claude-plugin/plugin.json` and now the plugin is gone from the Claude Agent SDK's init message. The path hasn't changed. Related?*

Quite possibly. `plugin.json` is the plugin's manifest, and when a plugin that has one fails to load, one of the standard checks is that the file is syntactically valid JSON. Reread your edit or run the file through a JSON parser. The `plugin_errors` field of the init message reports why a plugin is missing from the `plugins` list, so read that first.

This check only applies to plugins that include a manifest. The file is optional: without it, Claude Code auto-discovers the plugin's components from the directory layout.